**Giving one MCP server its own tool call limit in Claude Code**

Sometimes one Model Context Protocol (MCP) server needs a different time limit for tool calls than the rest. Claude Code allows a hard cap for that server alone: progress reports don't extend it, and it takes precedence over the cross-server `MCP_TOOL_TIMEOUT` variable. A ten-minute cap would be written as 600000, because the unit is milliseconds, and 1000 is the smallest value to use. The number goes in a `timeout` field in that server's configuration entry.